A shared helper function might insert a request-level cache setting into every Claude Messages API call, including calls whose final content block is already marked as a cache breakpoint. The duplication is accepted as long as both settings use one lifetime, for example the 5-minute default in both places or `"ttl": "1h"` in both places. In that case the top-level `cache_control` field, which requests automatic caching, simply has no effect. The API rejects the request with a 400 error if the two TTL values disagree.